**In Claude Code's session list, one of my remote sessions says `offline` and another says `can't receive cross-session messages`. Same thing?**

They behave differently when Claude sends to them with the `SendMessage` tool. For a session on another machine marked `offline`, the send goes through, and the message is delivered only once that session's machine reconnects, so expect a delay. For a cloud or other-machine session marked `can't receive cross-session messages`, the message never leaves your machine. You can recognize this second case from the result shown under `SendMessage`, which starts with `Not sent`. An `offline` target gets your message late, while the other target doesn't get that message at all.